The domain lists on the web search and web fetch tools are how you restrict those tools in Claude Managed Agents (beta) when you use a self-hosted sandbox. Each web tool takes an `allowed_domains` setting (`allowedDomains` in Java and PHP, `AllowedDomains` in C# and Go). Firewall rules on your side cannot do this job, since both tools run on Anthropic's servers and your firewall therefore does not limit them.